Consider a chat in which Claude Opus 5.5 declined a turn and Claude Opus 4.8 answered it. Routing the next turn back to Claude Opus 5.5 risks another decline, possibly a billed one, followed by another retry. Routing it straight to Claude Opus 4.8 skips that likely failed attempt, though the conversation then does without Claude Opus 5.5 for those turns. Among the ways to control refusal spend on Claude Platform, this one is called staying on the fallback model.